**Questions and answers: installing, configuring and releasing a plugin slash command**

The answers reflect the templates in the command-development skill of the plugin-dev plugin, found in anthropics/claude-plugins-official, which covers Claude Code slash commands.

*How does the README template tell users to get a command?* They install the plugin that contains it, using `/plugin install plugin-name`.

*Where do optional settings go?* The template shows a configuration file at `.claude/command-name.local.md`. The file is optional, and its settings, such as `default_arg: value` and `enable_feature: true`, are written as YAML frontmatter between `---` lines.

*What if the command is not found?* The template's troubleshooting advice is to ensure that the plugin is both installed and enabled.

*What if permission is denied?* Two things should be checked: file permissions and the allowed-tools setting. That setting is a frontmatter field in the command file, for example:

```
allowed-tools: Read, Bash(git:*)
```

*Does allowed-tools appear elsewhere in the guidance?* Yes. The skill's sample maintenance notes list using allowed-tools to limit Bash access as one of three security practices. The other two are validating all inputs to prevent injection and keeping no credentials in the command file.

*What should an author confirm before release?* The skill's checklist has twelve items:

- The frontmatter description is clear.
- `argument-hint` documents all arguments.
- Comments include usage examples.
- Common use cases are shown.
- Error messages are helpful.
- Requirements are documented.
- Related commands are listed.
- The changelog is maintained.
- The version number is updated.
- The README has been created or updated.
- The examples actually work.
- The troubleshooting section is complete.